The internal-comms skill's company newsletter guide, in Anthropic's anthropics/skills repository, assumes a company that is "pretty big: 1000+ people", with a variety of teams and initiatives. It therefore advises Claude to break the update into sections of similar things and to try to highlight the company's different areas well. The clusters it offers as possibilities are {product development, go to market, finance}, {recruiting, execution, vision} and {external news, internal news}.